**Picking up yesterday's work in a new chat**

On Monday, a school administrator named Hassan starts planning a parents' evening through Claude and books one room. On Wednesday he opens a new conversation to add another room, and Claude has no ID for the event.

Nothing was lost. The school's MCP (Model Context Protocol) server uses handles, which are IDs it gives Claude for saved records. A handle returned by a tool, such as `{"event_id": "7106843b-7d69-4e36-a6c6-1a29a8ff2e0b"}`, stays in the conversation where it was returned, and Claude reads it from there for later tool calls. In a new conversation Claude doesn't have it, although the event is still saved on the server.

The server's developer can close the gap by adding a tool that lists the signed-in person's events and their IDs. Claude can then find the `event_id` for Hassan's event in the new conversation.